Storing a prompt prefix for later reuse is more expensive than sending it as ordinary input to Claude. The premium is 25 percent over base input for a 5-minute lifetime, and the price doubles for a 1-hour lifetime. On Claude Opus 5.6 that turns $4 per million tokens into $5 or $8, while cache hits cost $0.20 and output costs $20 per million. The 1.25x and 2x figures are the cache write multipliers of Claude API prompt caching.